**`match` and `action` as update parameters in the Claude Tag API**

`match` and `action` are the two fields that an update to a Bundle's domain entry accepts in the Claude Tag API, a beta for Claude Enterprise organizations only. `match` selects the requests that the entry applies to, and `action` is `{"type": "allow"}` or `{"type": "block"}`. An update can carry one of them or both. Omitted fields keep their stored values, and this extends into `match`: if only `path_patterns` is sent, the stored `ports` and `methods` stay as they were. Switching `action` between allow and block is stricter and requires `ports`, `methods`, and `path_patterns` in the same request.